**`available` vs `active` on an EFS External Storage: what's the difference?**

They mark two successive stages in the Admin API for Enterprise Frontier Safeguards (EFS, in beta) customer-owned storage. An External Storage is Anthropic's record of your Amazon S3 bucket.

- `available`: the activate request passed every check on the bucket, its KMS key, and the roles. The bucket is ready to attach to a workspace.
- `active`: a request attaching the bucket to a workspace succeeded.

The second name promises less than it seems to. An attach doesn't take effect right away, and `active` doesn't tell you that it has. Reading the workspace back doesn't tell you either. The evidence is new objects arriving under `slab/` or `safeguards-data/slab/` in the bucket, and only if no other workspace already sends data there.